"As the engineering team, we want to refactor the database" is a task rather than a user story, because its focus is internal. Four other flaws also weaken stories. Wanting to "manage my team" is too large and should be split into specific capabilities. Wanting to "click a button" gives no benefit. Asking for "a dropdown menu" prescribes a widget where the need should be described, and wanting the product "to be faster" is too vague. These five common mistakes are catalogued in the write-spec skill of Anthropic's product-management plugin.